An application that routes tool-enabled Claude API requests between the Opus and Sonnet models of version 4.6 can use one set of numbers for the automatic overhead. The system prompt that the API adds to enable tool use takes 589 tokens under a `tool_choice` of `any` or `tool` and 497 tokens under `auto` or `none`, provided the request has at least one tool. That pair of values holds for Claude Opus 4.6 and for Claude Sonnet 4.6 alike.